**Telling a removed budget from an unchanged one, and reading agent changes**

A removed budget and an untouched budget look different in the record of a Managed Agents session update (beta, Claude API). Removal gives an explicit null, setting or replacing gives the new budget, and an update that left the budget alone omits the field. Changes to tools or mcp_servers are reported as the whole effective agent configuration after the update, so there is no diff to merge; without such a change, that field is missing too. These are the `budget` and `agent` fields of the `session.updated` event.